Tomás maintains a shared HTTP wrapper for his company's admin tools. While adding a call that lists colleagues' requests for more spending room, he has to decide whether the wrapper must reject calls that carry no version header, and which value to use as a sample.

On the Claude API's List Spend Limit Increase Requests endpoint, `GET /v1/organizations/spend_limit_increase_requests`, the `anthropic-version` header is an optional string. His wrapper therefore does not need to treat it as mandatory for this endpoint. Anthropic's example call does send it, with the value `2026-10-21`:

```bash
curl https://api.anthropic.com/v1/organizations/spend_limit_increase_requests \
    -H 'anthropic-version: 2026-10-21' \
    -H "Authorization: Bearer $ANTHROPIC_API_KEY"
```

Tomás can model the header as an optional string field in his wrapper and use `2026-10-21` when he wants to match that example.